`detect-breaking-changes`, in the anthropic-sdk-rust repository, compiles a use of every public item of the base, and hand-written items are included. It does not see what a function does. The repository's CLAUDE.md names the two things it misses, changed defaults and newly rejected inputs, and it tells contributors to the Anthropic SDK for Rust to call those out themselves.